A streamed Claude API response can end early, and PHP code should catch that case before it uses the assembled message. In the Claude PHP SDK, `Anthropic\Lib\Streaming\MessageAccumulator` collects the events, and the test to run ahead of `message()` is its `isComplete()` method. Throwing an exception on a false result stops the code from going further.

```php
use Anthropic\Lib\Streaming\MessageAccumulator;

$accumulator = MessageAccumulator::forMessages();
foreach ($stream as $event) {
    $accumulator->accumulate($event);
}
if (!$accumulator->isComplete()) {
    throw new RuntimeException('The stream ended early');
}
```